On the `memory` store, 128 is the most dynamic workflow agents that a session can have at once on a self-hosted Claude Managed Agents server, and the session-wide limit starts at exactly that figure. The per-run limit begins at 64, makes extra agents wait, and stops at the same 128. Going higher, up to 2000 for either limit, takes `store.backend: postgres`. The session-wide key is `workflows.max_live_threads`, and the per-run key is `workflows.max_live_threads_per_run`.